**Getting a token that can archive a service account**

Before you archive a service account in the Claude API, you need an OAuth access token scoped to `org:admin`, since Admin API keys are turned away. Two paths lead to such a token. It can come from a workload identity federation (WIF) rule, or it can come from logging in with the `ant` command and requesting the scope:

```bash
ant auth login --scope org:admin
```

A token from either path satisfies the beta Archive Service Account endpoint, `POST /v1/organizations/service_accounts/{service_account_id}/archive`.